**One difference between `closed` and `gateway` at sandbox startup**

Cluster DNS is tested in `closed` mode and not in `gateway` mode. For that test, a self-hosted Claude Managed Agents sandbox on Kubernetes tries TCP port 53 on each server listed in its pod's `/etc/resolv.conf`. Both modes share the internet test, which covers ports 53, 80, and 443 over TCP at the IPv4 address `1.1.1.1` and the IPv6 address `2606:4700:4700::1111`. These probes belong to the startup checks, which keep a sandbox from starting when a blocked address is reachable.